A diagram on page 4 of a PDF manual will never be the target of a reference in Claude's answer, while the sentences printed around it can be. When the Claude API processes a PDF for cited answers, it pulls out the text and divides it into sentences as the citable units. Images in the file can't be cited, and the same holds for images generally. This text-only scope is a limit of the citations feature.